For an Anthropic-operated Claude platform outside AWS, a developer has one choice on each of the other two clouds. On Microsoft Azure, that platform is Microsoft Foundry. On Google Cloud, it is Claude Models on Google Cloud (Anthropic managed). Google Cloud also carries a second offering that Anthropic does not operate: the partner-operated platform called Claude Models on Google Cloud (Google managed).